Staff at a design agency on the Claude Team plan report that Claude won't send their mockups to a connected project tool. They escalate to Rashid, an Owner of the organization.

File transfers for Claude connectors let a connector's tool receive files from Claude or return files to it, and on Team and Enterprise plans an Owner must switch them on. Rashid goes to **Organization settings > Connectors**. Under **File transfers**, he turns on the **File uploads to connectors** toggle, the **File downloads from connectors** toggle, or both. Sending mockups to the tool is an upload.

Some organizations can't use file transfers, such as those with HIPAA settings, zero data retention, customer-managed encryption keys, an IP allowlist, or a default workspace that keeps data outside the US.